Ten minutes before emailing a report, a bookkeeper notices that the PDF was built from an older document. He removed some figures earlier, and he wants a direct way to confirm that nothing sensitive can still be read or recovered from the file on his desktop.

With the Omitly plugin added to Claude, he can use its command:

```
/check
```

The Omitly listing in the Claude marketplace says that /check checks a local PDF for sensitive content that is still exposed or recoverable before it leaves the machine. Timing matters here, so he runs it ahead of attaching the report to the email. The check is on-device, meaning that it runs on his own computer, and the listing states that "the PDF never leaves your machine". Omitly is described as free, and it is added with "Add to Claude" at claude.com/marketplace/plugins/omitly.